**Four multiple-choice items on Messages API availability, with explained answers**

The Messages API is the Claude Platform interface for direct model prompting. Its endpoint is `/v1/messages`.

**1. How do the platforms that support the Messages API divide up?**
(a) Two AWS, two Google Cloud, one Microsoft Foundry, one Claude API
(b) Three AWS, two Google Cloud, one Microsoft Foundry, one Claude API
(c) Three AWS, one Google Cloud, one Claude API

Answer: (b). The total is seven. The AWS three are Amazon Bedrock, Amazon Bedrock (bedrock-runtime) and Claude Platform on AWS.

**2. Which version of Claude Models on Google Cloud lists Messages API support for more models?**
(a) Anthropic managed
(b) Google managed
(c) Neither

Answer: (c). Both versions carry the same listing, Available for all models.

**3. What is the zero data retention (ZDR) status of requests to `/v1/messages`?**
(a) Not eligible
(b) Eligible, with no qualification
(c) Eligible, with restrictions that apply to Covered Models

Answer: (c). Option (b) drops the qualifier. Covered Models is Anthropic's term for the models to which the restrictions apply, and teams with data retention requirements need to keep it in view along with the word "Eligible".

**4. What does the HIPAA entry for `/v1/messages` contain?**
(a) "Eligible" and no further details
(b) "Eligible" and a restriction for Covered Models
(c) A list of supported models

Answer: (a). The HIPAA entry gives a one-word status, and its details field is empty. Option (b) borrows wording that belongs to the ZDR entry.